# Scoring whether a generated regex is valid

When a prompt asks Claude for a regular expression, the way to test its syntax in Python is to compile it. The call `re.compile(text.strip())` works on a valid pattern and raises `re.error` on an invalid one. An evaluation awards 10 points in the first case and 0 in the second. In code-based grading, where generated code is checked by parsing it, this logic lives in `validate_regex`:

```python
import re

def validate_regex(text):
    try:
        re.compile(text.strip())
        return 10
    except re.error:
        return 0
```